**Data handling on Agent Platform, Bedrock, and Foundry**

Google Cloud's Agent Platform and Amazon Bedrock share one arrangement when they serve as the inference provider for Claude Desktop on third-party (3P): the cloud provider governs data handling at the inference endpoint. Microsoft Foundry works differently. On Foundry, Anthropic operates the Claude models, and it handles conversation data as an independent processor for Microsoft. The choice of provider therefore determines who handles conversation data once it reaches the endpoint.